Two verified artifacts out of three is not enough to deploy a Claude Enterprise MCP tunnel release, and any shortfall means the release stays undeployed. You go ahead only when the Helm chart and the `tunnel-gateway` and `tunnel-client` images have each been verified. At that point, deploy by those same digests, and copy the release over if you work from a private registry. The result that you're counting comes from the cosign signature and provenance check.